# Troubleshooting: missing or blocked content in the built-in browser of Claude Desktop on 3P

These entries cover the site policy of Claude Desktop on third-party (3P), set with `builtinBrowserDefaultDomainPolicy`. Its `block` value lets Claude open only the sites in `builtinBrowserAllowedDomains`.

**A video player or sign-in form is empty on an allowed page.** Under `block`, a frame loads only from a site that the policy allows. Add the embedded site to `builtinBrowserAllowedDomains`.

**Images, styles, or scripts are missing.** Check the version. Before 20.3155.0, `block` loads images, styles, scripts, and data only from allowed sites, so list the serving hosts until devices update. From 20.3155.0, a page loads them from any site outside `builtinBrowserBlockedDomains`, and its scripts can send data to those sites too.

**A subdomain won't open.** A hostname entry covers itself and its `www.` form only. A `*.` wildcard covers all subdomains and leaves out the bare domain. In the allowed list, wildcards on public suffixes such as `*.github.io` or `*.co.uk` are ignored, so name each site.

**An allowed site stays closed after `allowedEgressHosts` was set.** That key names the hosts pages can load from and send to. It also narrows the sites Claude can open under `allow`, and under `block` before 20.12914.0. From that version, sites allowed under `block` stay open, for loading and sending as well. Adding a host there also opens it to Claude's shell commands and Web Fetch.

**A user opened a blocked site.** This is expected, because the policy binds Claude only. The pane shows "This site is blocked by your organization's policy", and Claude's tools are off there. Under `block`, that page may look incomplete, since its frames load only from its own site and allowed sites.